**Q: We use wildcards in our srt deny list on Windows. If a matching file shows up halfway through a session, is it protected?**

No. Anthropic Sandbox Runtime (srt) on Windows (alpha) expands glob patterns to concrete paths at `initialize()` time, so a matching path that appears later is not covered. Directory targets are supported, and their ACEs (access control entries) inherit to the whole subtree.

A pattern is walked from the literal directory it starts with. That can be a drive root or the root of a share, as in `C:\Users*\.ssh\*` or `\\server\share\*.pem`. Take care with a `**` placed right below such a root, because it lists the whole volume.